**One question with the amount out, the balance left and the payroll**

"That's USD 22,140 out on Thursday, leaving USD 31,400 against an USD 18,900 payroll on the 15th. Send it?" This invented approval question shows how a payment proposal should end. Before it, the owner sees the bill count and total, the past-due bills, the dollar value of an available early-pay discount, the held bills with their reasons, and the balance after the run set against payroll. The illustration, about a fictional owner named Ray, closes the Payment Run reference of the ap-processor skill in Anthropic's Small Business plugin.